`claude_code.lines_of_code.count` is a Claude Code OpenTelemetry metric for measuring productivity. It tracks code additions and removals, and it can be broken down by model. Two neighboring metrics answer a different question: `claude_code.commit.count` and `claude_code.pull_request.count` help a team understand how Claude Code affects its development workflows, through commits and pull requests rather than lines changed.